# Worked example: from "in meeting" to a transcript

Consider a Linux bot built on the Zoom Meeting SDK that has authenticated and asked to join a meeting so that it can transcribe the conversation in real time. The code below follows the Meeting SDK Linux scenarios guide in the partner-built Zoom plugin of Anthropic's knowledge-work-plugins repository.

The bot acts once `onMeetingStatusChanged` delivers `MEETING_STATUS_INMEETING`. It fetches the recording controller, asks whether raw recording is allowed, starts it only on `SDKERR_SUCCESS`, and subscribes a delegate (a callback object) to audio. Starting raw recording enables raw data access.

```cpp
if (status == MEETING_STATUS_INMEETING) {
    auto* record_ctrl = meeting_service->GetMeetingRecordingController();
    if (record_ctrl->CanStartRawRecording() == SDKERR_SUCCESS) {
        record_ctrl->StartRawRecording();
    }
    auto* audio_helper = GetAudioRawdataHelper();
    audio_helper->subscribe(new TranscriptionAudioDelegate());
}

class TranscriptionAudioDelegate : public IZoomSDKAudioRawDataDelegate {
    void onMixedAudioRawDataReceived(AudioRawData* data) override {
        sendToTranscriptionAPI(data->GetBuffer(), data->GetBufferLen());
    }
};
```

**When the check succeeds.** Audio arrives as PCM at 32kHz in `onMixedAudioRawDataReceived`. The delegate hands the buffer and its length to the transcription service, and storing the transcript completes the architecture.

**When the check fails.** The guide's runtime capability detection supplies a second path, local recording, guarded by its own test:

```cpp
SDKError canRecord = record_ctrl->CanStartRawRecording();
if (canRecord != SDKERR_SUCCESS) {
    if (record_ctrl->CanStartRecording(true) == SDKERR_SUCCESS) {
        record_ctrl->StartRecording(time, path);
    }
}
```

In that branch the bot calls `StartRecording(time, path)` only after `CanStartRecording(true)` has returned `SDKERR_SUCCESS`.